A freelancer building a simple interview app for a recruiting firm just wants each candidate's video to appear in a window. He has no interest in converting pixels himself.

The Canvas API of the Zoom Video SDK suits this case, because the SDK does the rendering. According to the Zoom plugin's Windows guide in anthropics/knowledge-work-plugins, `GetVideoCanvas()` on an `IZoomVideoSDKUser` returns an `IZoomVideoSDKCanvas*`. The canvas has four methods: `subscribeWithView(hwnd, aspect, resolution)` attaches the video to a window, `unSubscribeWithView(hwnd)` detaches it, and `setAspectMode(aspect)` and `setResolution(resolution)` adjust the display.

```cpp
IZoomVideoSDKCanvas* canvas = user->GetVideoCanvas();
canvas->subscribeWithView(hwnd, aspect, resolution);
// when the tile closes
canvas->unSubscribeWithView(hwnd);
```

The guide recommends this path for standard video conferencing interfaces and credits it with the best quality, no CPU overhead and automatic scaling.